Auto permission handling for the agent toolset of a Claude Managed Agents agent is built in Go from the inside out. The innermost value is an empty policy struct, `&anthropic.BetaManagedAgentsAutoPolicyParam{}`. It becomes the `OfAuto` variant of a permission policy union, and that union is assigned to `PermissionPolicy` in the toolset's default configuration. The full names of those two beta types are `anthropic.BetaManagedAgentsAgentToolsetDefaultConfigParamsPermissionPolicyUnion` and `anthropic.BetaManagedAgentsAgentToolsetDefaultConfigParams`.

```go
policy := anthropic.BetaManagedAgentsAgentToolsetDefaultConfigParamsPermissionPolicyUnion{
    OfAuto: &anthropic.BetaManagedAgentsAutoPolicyParam{},
}
defaults := anthropic.BetaManagedAgentsAgentToolsetDefaultConfigParams{
    PermissionPolicy: policy,
}
```